`thinking` is an optional field on turns in a `/claude-api build-eval` trace file (`traces/<id>_rep<k>.json`). It holds a Claude app's extended thinking and sits on the `assistant` or `tool_call` turn that the thinking preceded. Tool calls get separate entries with a `name` and pretty-printed arguments in `content`, and results get entries of their own.

```json
[
  {"role": "tool_call", "name": "get_quote",
   "content": "{\n  \"symbol\": \"AAPL\"\n}",
   "thinking": "Need the current price."},
  {"role": "tool_result", "content": "{\"price\": 187.42}"}
]
```